**Scaling a converted Zoom frame to fill a window**

Once a raw Zoom Video SDK frame has been converted to RGB, it has to be stretched to the window's client area. GDI does this with `StretchDIBits`, called between `GetDC` and `ReleaseDC`:

```cpp
RECT rect;
GetClientRect(hwnd, &rect);

StretchDIBits(hdc,
    0, 0, rect.right, rect.bottom,  // Destination
    0, 0, width, height,              // Source
    rgbBuffer, &bmi,
    DIB_RGB_COLORS, SRCCOPY);
```

The `bmi` argument is a `BITMAPINFO` with `biHeight = -height` (negative for top-down), `biPlanes = 1`, `biBitCount = 24` and `biCompression = BI_RGB`. The Zoom plugin's `video-sdk/windows` skill wraps these steps in a function named `RenderToWindow`.